The Claude Console's **Usage** page (`platform.claude.com/spending/api-usage`) and **Cost** page (`platform.claude.com/spending/cost`) show your organization's totals, and usage from Claude Managed Agents (beta) sessions is counted in both. The **Usage** page has a **Group by** control. Choosing **Agent** there breaks token usage down by agent, which shows how many tokens each agent consumed.